**Any harm in linking every cloud account we own to our Anthropic organization, just to get it over with?**

Be selective. A linked cloud account is an AWS account, Google Cloud project, or Azure subscription that you've proved you administer. Anthropic programs that your organization is already approved for can apply as soon as an account is linked, so link only the accounts that should have those programs.

Linking everything also won't earn you new programs, because a link isn't an approval. Your organization still needs approval for each program separately. Some programs, such as the Cyber Verification Program, also have access levels that you turn on for each account. Only Anthropic can unlink an account afterward.